A developer at an events company already collects transcripts of Claude work done on staff laptops. Her archive lacks the conversations that planners start with Claude from Slack, along with the Cowork jobs that never run on anyone's machine.

Those belong to a second endpoint family in the Compliance API: the remote session endpoints, which cover Claude Enterprise sessions in the cloud. They return three kinds of session:

- Cowork sessions that run in the cloud
- Claude Tag sessions started in Slack
- Sessions in the new projects experience

No different kind of credential is involved. The Compliance Access Key with `read:compliance_user_data` that reads sessions on users' machines also reads these. Cowork coverage is stable, while Claude Tag and the new projects experience are covered in beta, so her Slack archive depends on beta coverage.